**Q: I assume a WebSocket client is all I need to start reading Zoom RTMS streams. Can I just connect?**

A WebSocket client alone isn't enough. The Zoom plugin's use-case page for Zoom RTMS (Realtime Media Streams), in Anthropic's knowledge-work-plugins repository, lists three prerequisites: the RTMS feature enabled on the app, a webhook endpoint, and a WebSocket client. You have named only the third. The webhook endpoint matters because the app receives the `meeting.rtms_started` event there, and in the plugin's example code that event's payload carries the `server_urls` that the WebSocket client connects to.